Jonas, a researcher who writes simulation code, updated Claude Code after months away. His new terminal session ran commands and edited files without stopping to ask, though he had changed no settings.

What changed is the built-in starting permission mode, meaning the mode a session opens in unless a setting or flag selects another. With Claude Code v2.1.283 or later, that mode is auto mode for interactive terminal and VS Code sessions, on every plan and every provider. In auto mode a classifier model reviews actions in place of routine prompts. Earlier versions started this way only on Pro, Max, Ultra, and Team plans.

Jonas can switch a running CLI session with `Shift+Tab`. To be asked before most edits, shell commands and network actions, he starts in Manual mode:

```bash
claude --permission-mode manual
```